Before recommending a training video to her cloud team, Mei wants to know who is speaking, which companies they work for, and whether she is looking at a live talk or a recording.

For "How to control costs and show ROI for Claude Code on Google Cloud", listed as on demand on claude.com, the answer is a recording. The event is pre-recorded and is a rebroadcast of a session held on 1 September. It has two featured speakers, one from each company involved. Roy Arsan works in Applied AI at Anthropic. Ivan Nardini is a Developer Relations Engineer (AI/ML) at Google Cloud. Mei can therefore tell her team that the webinar repeats the 1 September session and that both Anthropic and Google Cloud are represented among the presenters.